**Reading a validation message from left to right**

A university IT team keeps a spreadsheet of event names that feeds a Claude Compliance API query. Someone edits the list, and the scheduled job begins logging a 400 `invalid_request_error`:

```text
activity_types[].0: Input is not one of the permitted values.
```

The line says where to look. When a query parameter's value fails validation, the Compliance API starts the message with the parameter name, here `activity_types[]`. For an array parameter, the element's position follows, here `0`. The rest states the constraint that failed: this value is not a supported activity type.

The team should check the element at that position against the supported `activity_types[]` values, correct it, and resend. Their job's error handling should branch on the status code and `error.type`, because message wording might change over time.